A student in a consumer protection clinic sees a fact in the file that looks bad for his client, but he can't tell if it really matters where he practices. He asks how the drafting tool will treat it.

In the legal-clinic plugin of Anthropic's claude-for-legal repository, the memo skill (`/legal-clinic:memo`) has Claude list strengths as facts that seem helpful, with the reason, and labels them as points the student should test. Weaknesses are facts that seem harmful, with the reason, and the student is to assess how serious each one is. Where the harm depends on state law, Claude adds a flag of this shape:

```
[UNCERTAIN: whether [X] is actually a weakness — depends on [State] rule on [Y]]
```

His doubtful fact would carry that flag, telling him that his state's rule decides whether it counts against the client at all.